**CreateVault and ListVaults share one path**

CreateVault makes a new vault in Claude Managed Agents (beta), and ListVaults lists vaults. A vault stores credentials that Anthropic manages on the developer's behalf. Both operations use the path `/v1/vaults`, and the HTTP method tells them apart:

```
POST /v1/vaults    CreateVault
GET  /v1/vaults    ListVaults
```

Each request needs the `anthropic-beta: managed-agents-2026-04-01` header along with `anthropic-version` and an API key.